**Assembling PIL frames into a Slack-optimized GIF**

Frames for a Slack GIF can be collected singly or in bulk: a single PIL Image goes in through `add_frame(frame)`, and a whole list goes in through `add_frames(frames)`. Saving then takes three options named `num_colors`, `optimize_for_emoji` and `remove_duplicates`, as here:

```python
builder.save('out.gif', num_colors=48, optimize_for_emoji=True, remove_duplicates=True)
```

The `builder` offering these methods is created with `GIFBuilder`, found in `core.gif_builder` within the slack-gif-creator skill of Anthropic's anthropics/skills repository.